Questions about what a conversion keeps and what it loses, which settings apply, whether it is free, or what a given file format is are answered by one part of the Convertfile plugin for Claude. The same part carries out conversions of a picture, a sound or a text file with Convertfile. Its name is convertfile-conversions.